# Troubleshooting: an image conversation on the Claude API starts failing

**Symptom.** Early requests succeed. Later in the same conversation, the Claude API returns an `invalid_request_error` whose message mentions "many-image requests" and gives a limit in pixels.

**Cause.** The request now carries more than 20 images. Past that count, a tighter dimension limit governs each image in the request, including images that were accepted earlier. The pixel figure in the message is the current limit.

**Why the count is higher than expected.** The newest turn is not the only one counted. Every `image` block adds to the total:

- images from previous turns that are resent with the history
- images nested in `tool_result` content, such as screenshots returned to the computer use tool
- document blocks such as PDFs, but only on Amazon Bedrock and Claude Models on Google Cloud (Google managed)

Look for duplicates as well. Claude Opus 5.6, like the other vision models, has access to all images from earlier turns. A follow-up `user` turn needs only its new images and the question, and pasting old images into it raises the count for nothing.

**Fix.** Two remedies work on every platform. Resize each image so that width and height are both at most 3,000 px, or hold the request to 20 or fewer image and document blocks.

**A similar failure with a different cause.** A validation error on a single screenshot can point to the model's own resolution limits. Ordinary oversized images are downscaled, but screenshots and zoom images returned in a `tool_result` to the computer use and browser use toolsets are rejected when they exceed those limits. Shrink them in your application before returning them. Any other image can be given the same reject-instead-of-downscale treatment through the image block's `transformations` field.